Thinking text that trickles in and then jumps ahead by a big piece is normal in a Claude API stream, and batch processing of content is the cause. A client should likewise avoid marking a thinking block as textless after seeing one event with an empty string, since blocks that do have text can include such events. Both behaviors apply to the `thinking_delta` event.